**How do I verify Linked billing charges the right party without involving a real customer?**

**Answer:** Use a test customer, which is a second Claude organization that you own. Linked billing (beta on the Claude API) bills your requests to a customer's Claude organization, and running the flow against your own second organization lets you check which of the two pays.

One condition applies to that organization: it has to pay Anthropic directly. It can do that through invoiced billing, or through credit that can pay for these requests. Confirm that your second organization meets this condition before you begin the linking flow, then link it the way a customer would.